Much of a person's work sits outside a chat with Claude, in spreadsheets, email threads and project trackers. Without access to those tools, someone who wants help with quarterly figures has to paste in a copy, and each new conversation begins with no context. Claude can instead reach the tool where the material lives, so a question refers to the real document or the real thread. The feature that gives Claude this reach into everyday work tools is called connectors.